# Worked Example: From Receivables to the #1 Priority

This example fills in part of a Business Pulse report, using the output template of the business-pulse skill in Anthropic's Small Business plugin. The business and its figures are hypothetical. Its `## Business context` block gives `GBP` as the ISO currency code, so every amount starts with that code and no bare currency symbol appears. Thousands are shortened with "k", the same way the template writes `AUD 43k`; millions would look like `GBP 1.2m`.

Cash & Finance reports the cash balance with its week-over-week (WoW) change, month-to-date (MTD) revenue versus last month, and outstanding accounts receivable (AR, the money customers owe) across open invoices:

```markdown
- **Cash balance**: GBP 60k (▼ GBP 5k WoW)
- **MTD revenue**: GBP 22k vs. GBP 20k last month (▲ 10.0%)
- **Outstanding AR**: GBP 12k across 5 open invoices

**AR aging**
- 0–30 days: GBP 7k
- 31–60 days: GBP 3k 🟡
- 61+ days: GBP 2k 🔴
```

The aging list has exactly three buckets. The 31–60 day line gets a yellow flag whenever it is nonzero, and the 61+ day line gets a red flag whenever it is nonzero, so both are marked here. Below the buckets, an "Overdue > 30 days" list names each customer, the amount and the number of days overdue.

Near the end of the report, "#1 Priority" states one specific thing to act on today and names amounts, people and deadlines. The template rejects vague advice such as "review cash flow" and offers this model instead: "The USD 4,200 invoice from Acme Corp is 23 days overdue. Call Sarah Chen at 415-555-0192 today."